**The durable event log in Act 1 of the Research Desk workshop**

The durable event log is what Anthropic's Research Desk workshop calls "the whole workshop in miniature." It shows up at the end of Act 1, when the participant opens the Desk tab and says hello to the head-of-research agent. The reply streams in from a Claude Managed Agents session that lives at Anthropic, not in the browser. As a result, the tab can be closed and reopened and the conversation is still there.